The safety plan offered through Claude's crisis support resources is a short, personal guide to turn to when things feel hard. It helps a person spot their own warning signs, then lays out things that help them cope, people they can reach out to, and ways to make their surroundings safer. It is not a substitute for crisis support. Anyone in crisis or thinking about hurting themselves right now should contact a helpline at claude.findahelpline.com, or emergency services if in immediate danger.